**`autoCompactEnabled` and the Auto-compact toggle**

`autoCompactEnabled` is the setting that the **Auto-compact** toggle in Claude Code's `/config` writes to user settings. When you turned auto-compact off there, the interactive context-limit line gains a hint:

```text
Context limit reached · /compact or /clear to continue · auto-compact is off · /config to turn it on
```

The hint shows only when a `/config` change would take effect. It is absent, for example, when `DISABLE_AUTO_COMPACT` or `DISABLE_COMPACT` turned auto-compact off, or when a higher-precedence scope such as project or managed settings set `autoCompactEnabled` to `false`. Before v2.1.235, the line carried no auto-compact hint.